**Exchange promptly, and only once**

Parking an approval result in a slow queue is risky in Claude Platform OAuth (beta): the code from the callback expires after 5 minutes and can't be used twice. The earlier step is similar, since the `request_uri` from the pushed authorization request (PAR) endpoint works once and lasts 10 minutes. To finish in time, the app sends the token endpoint `code`, the PKCE `code_verifier`, the same `redirect_uri` as in the authorization request, `client_id`, `client_assertion_type`, and `client_assertion`, under `grant_type=authorization_code`.